**Do approve and deny calls count against the same quota as listing limits?**

*I'd guess reads and writes are metered separately for Claude Enterprise admins.*

They share one quota. All eight Spend Limits API endpoints, four for spend limits and four for spend limit increase requests, fall under a single per-organization limit of 60 requests per minute. Requests over it return 429 Too Many Requests.

So add everything together when you plan. If a dashboard makes 45 list calls in a minute and a script sends 20 approvals in that same minute, the organization has made 65 requests and is over the limit. Because the limit applies per organization, pace all of your jobs against that one total.